The limit on active CA certificates for an MCP tunnel is two, which exists so that certificates can be rotated without downtime. In the Claude Console, register the new certificate next to the old one. Redeploy your proxy with the new key pair, confirm that traffic is flowing, and then click **Revoke** on the old certificate's row. The revoked entry is not removed from the list; it remains there with a **Revoked** badge. MCP tunnels on Claude Platform are in research preview.